The bucket chosen under **Sealed Safety Data storage** can also be selected for **Safety Case and Transcript storage** in a Claude Platform workspace using Enterprise Frontier Safeguards (EFS, in beta). You can select it when you first save or at a later time. An Amazon S3 bucket qualifies only if it can receive Transcripts (readable prompt and response copies) and Safety Cases. With Google Cloud Storage, the Data retention page has to show that setting.